**Your own Compose files versus edited release files**

Operator files in a self-hosted Claude Managed Agents Docker Compose directory fall into two groups at upgrade time. Files you added are copied to the new Compose directory, and relative paths in your own Compose files are checked to see that they still work. Files from the old archive that you edited are handled differently: repeat the edits in the new release's versions, since copying the old ones would drop the new release's changes.